Last month a colleague shared a budget doc with Ingrid, an office administrator, and she also built a slide deck of her own in Claude. Now she is scrolling through old conversations and messages trying to find both. She also wants to begin a new doc without facing a blank page.

The artifacts tab in Claude answers both needs. Artifacts are the things Claude creates from a chat, such as documents, slide decks and dashboards. The tab gives access to all the artifacts Ingrid has made and all those that have been shared with her, and it is also where she can start from a template.

She opens the artifacts tab, finds the budget doc and the deck, and picks a template for the new piece. What she can make and share depends on her plan.